**Q: Price and market cap in the S&P Global earnings-preview-beta template: which calls?**

Both come from S&P Capital IQ, and the report template for the earnings-preview-beta skill (S&P Global plugin, anthropics/financial-services repository) records each call in the Valuation group of its appendix. The current stock price uses daily prices, and market cap uses the capitalization call:

```
get_prices_from_identifiers(identifier='[TICKER]', periodicity='day')
get_capitalization_from_identifiers(identifier='[TICKER]', capitalization='market_cap')
```

`[TICKER]` is the placeholder for the company's ticker symbol. In the appendix table the price row shows a value formatted as `$[XXX.XX]` and the market cap row shows `$[XXX.X]B`, each with the label "S&P Capital IQ" placed before the call that produced it.